An agricultural sensor startup has a Python service that summarizes field readings with Claude. Its office network only reaches the internet through a proxy, so an engineer builds a bare HTTP client object, sets the proxy on it and hands it to the Anthropic Python SDK.

The SDK ships its own client classes for this job. `DefaultHttpxClient` goes with the synchronous `Anthropic` client and `DefaultAsyncHttpxClient` is the asynchronous counterpart. Either one is passed as `http_client`, and using them keeps the SDK's default timeouts and connection limits intact.

```python
from anthropic import Anthropic, DefaultHttpxClient

client = Anthropic(
    http_client=DefaultHttpxClient(proxy="http://my.test.proxy.example.com"),
)
```

A raw `httpx2.Client` is the wrong substitute, since preserving those defaults is the reason the SDK classes exist. A client from the older `httpx` package should never be passed: since version 1.0 the `anthropic` package is built on `httpx2`, and `httpx` objects are rejected or fail at request time.